Retail data held in Vazen, specifically shelf, sales and shopper data, can be analysed conversationally in Claude through a marketplace plugin. Conversational analytics on those three kinds of data is the stated purpose of Ask Vazen. Someone looking for it will find the plugin in the Claude marketplace under the address claude.com/marketplace/plugins/ask-vazen.